The Salesforce connector is a listing in the Claude marketplace on claude.com. Its tagline reads "Sell, serve, and operate at scale with Salesforce." From the listing page, a user can add the connector to Claude with the "Add to Claude" link, which opens in a new tab. The listing describes the connector as the Salesforce MCP Server.